An event ticketing team runs its storefront in PHP, its organizer dashboard in Ruby, and its billing service in Java. Each service asks Claude for JSON in a fixed shape, and the developers are about to write three separate scripts to rework their schemas before sending them.

The SDK helpers for structured outputs are worth examining first. Structured outputs is the Claude API feature that makes Claude's response follow a JSON schema sent with the request. With the helpers, the SDKs transform schemas, and Java, PHP, and Ruby each have language-specific options, so every service should look at the options for its own language.

Raw JSON remains a route for schemas that come from a file, an OpenAPI spec, or runtime code. In the PHP SDK, that means passing an associative array to `JSONOutputFormat::with()` inside `OutputConfig::with()` and decoding the response text with `json_decode()`.